A regional newspaper connected Claude to its article archive and let the setup process create the certificate authority. The newsroom developer assumes everything certificate-related now looks after itself, and asks what is left to watch.

His install is an MCP tunnel in Claude Enterprise with the setup token certificate option, and two certificate dates still need reminders. The first belongs to the certificate authority (CA) that setup created. Its expiry date is on the tunnel's page under **Organization settings > Tunnels** in claude.ai, and he must replace that CA before then.

The second belongs to the server certificate, and its date is found in the install itself. His job there is to check that the daily renewal runs. That renewal signs a new certificate with the install's CA when 30 days or less remain, without checking the CA's own expiry date.